**After moving to a new release of self-hosted Claude Managed Agents, the server no longer sees our mounted key file or the extra variable we passed it. `.env` still has the values. What happened?**

The upgrade replaced `docker-compose.yml`, and your edits lived in the old copy. Two kinds of edits need repeating in the new release's file: variable names you added to the `environment:` list of the `cma-server` service, and mount lines you added to `x-server-mounts`, such as:

```yaml
- ./gcp-key.json:/etc/cma-server/gcp-key.json:ro
```

Values in `.env` don't help on their own, since the server container gets only the variables named in that `environment:` list. Restore the edits and run `docker compose up -d`. On future upgrades, make them before you start the new stack.